**Q: Can you show what a good QuickDesign prompt looks like for adding a product while the background stays put?**

The QuickDesign skill gives this example of a correct setting-locked prompt, one where the scene stays tied to the creator's photo. `@Image1` is the avatar photo and `@Image2` is the product reference:

```
Edit @Image1 to add a beige low-top sneaker matching @Image2 EXACTLY,
held with both hands at chest level. Keep the room, lighting, outfit,
hair, makeup, jewelry, and pose framing unchanged from @Image1.
```

The prompt names what must stay the same without describing how any of it looks. The skill's guidance is to trust the reference image and describe only what is new, since verbose, scene-prescriptive prompts inadvertently trigger compose mode, in which `nano-banana-2` renders a fresh image instead of editing the photo.